A plugin in Claude Cowork is the bundle you build when you want a set of skills to reach a whole team efficiently. Skills often begin as one person's way of working. The ones that belong in a team plugin have moved past that stage: they have been run through evals, and they hold up on the use cases of more than one person. Once a team has a handful of such skills, packaging them as a plugin is how the workflows scale.